Cells with no known type can be given the value "Unknown" in the cell type annotations of an AnnData object. Anthropic's Bio-Research plugin states this in its scvi-tools data preparation reference, which keeps those annotations in the `labels` column of the cell metadata DataFrame `adata.obs`. The model this data format applies to is scANVI.

```python
adata.obs["labels"]
```